A plan change is on the calendar at an appointment-booking software company, and the developer is listing what might stop working afterwards. If the destination is a HIPAA-ready Enterprise plan, upload screening belongs on that list.

Inference hooks, the Claude Enterprise feature that holds traffic for verdicts from an organization's AI security server, includes file checks in beta. An organization that moves to a HIPAA-ready Enterprise plan loses those file checks, and the settings page gives no notice. On that plan, and for a few other organization types, the file settings can't be used and don't show, and **Check prompts and tool calls** can't be turned off.

Since no warning will appear, the developer should tell the team before the move that the server's file rules will no longer screen uploads.